Consider a custom build tool that gets three answers on the Messages API: "Queued" right after the call, "Halfway" some minutes on, and "Done" at the end. The first two blocks carry `status: "running"` and the third doesn't. Async tools, supported on Claude Opus 4.8 and newer models, name each block by when it's sent and by what it does to the call. "Queued" is first and running, which makes the call async. "Halfway" is late and running, which is a progress update. "Done" is late and final, so the call ends there.